**Q: We've always listed quarantines under corrective actions. I gather the 8D drafted by root-cause-capa in Claude for Manufacturing won't accept that in D5?**

That's right. In the skill's 8D report, D4 holds the ranked causal chains and D5 holds corrective actions. Every D5 action names, on its own line, the D4 link it breaks, for example "breaks link 2, hardness above nominal, by adding incoming hardness verification". A quarantine or a re-inspection breaks no link, so it is not a corrective action. Such an action is moved to D3 if it is containment. Otherwise it is labelled "improvement, not corrective action" and left outside D5.